**Responses that end before Auto mode verdicts arrive**

The model provider's Auto mode review returns verdicts, and a response passing through an LLM gateway can end before those verdicts reach Claude Desktop on third-party (3P). An administrator should treat that as a streaming and timeout issue. It is recognizable by what users report while using Auto mode: a task displays `API Error: Connection lost mid-response` first, or the Code tab displays cards titled `Connection problem`.